# Timeline: Access Policy over the Life of a Bot in the Telegram Plugin for Claude Code

The `/telegram:configure` skill in Anthropic's Telegram plugin, part of the claude-plugins-official repository, expects a bot's direct-message (DM) policy to change as setup progresses. The stages run in this order.

**Stage 1: IDs are unknown.** The `pairing` policy exists, in the skill's account, as a temporary way to capture Telegram user IDs that the user does not yet have. A person DMs the bot, receives a code in reply, and is approved in Claude Code:

```
/telegram:access pair <code>
```

**Stage 2: IDs are captured.** Pairing has now done its job and should be turned off. The skill's goal for every setup is `allowlist` with a defined list of senders:

```
/telegram:access policy allowlist
```

Claude is instructed not to skip the offer to lock down and never to present `pairing` as the right long-term choice.

**Stage 3: someone new needs access.** One route is for the newcomer to message @userinfobot and hand over their numeric Telegram ID. The other is a short return to pairing, after which the newcomer DMs the bot, gets paired, and the policy is switched back:

```
/telegram:access policy pairing
```

**Timing at every stage.** Each of these policy changes applies immediately and without a restart, because the plugin's server re-reads `access.json`, the access policy file, on every inbound message. The bot token behaves differently. It lives in `.env`, which the server reads once at boot, so replacing it at any stage requires a session restart or `/reload-plugins`.